**Pairing session: choosing an advisor for a Claude Fable 5.2 executor**

Two engineers were wiring up the advisor tool on the Claude API, in which one model (the executor) does the task and consults a second model (the advisor).

Priya's draft kept `claude-fable-5-1` as advisor and moved the executor to `claude-fable-5-2`. Tomás stopped her: a Claude Fable 5.2 executor accepts `claude-fable-5-2` or `claude-mythos-5-2` as its advisor and nothing else.

She suggested Mythos, assuming it would be the stronger voice. He explained that Claude Mythos 5.2 is the same model as Claude Fable 5.2, with identical capabilities, limits, per-token pricing and API behavior. What differs is who may call it: only organizations verified through an Anthropic program such as the Cyber Verification Program. Their company was not verified, which settled the advisor as `claude-fable-5-2`.

Priya then asked about capacity. Claude Fable 5.2 has its own rate limit, Tomás said, distinct from the pool that Claude Fable 5.1 shares with Claude Fable 5, and it has no Priority Tier. The Mythos side is arranged differently. That line ran from the invitation-only `claude-mythos-preview` through Claude Mythos 5 and 5.1 to 5.2, and those last three count against one combined limit.

Scanning the rest of the tool list, they found `computer_20251124`. Claude Fable 5.2 answers that computer use tool with a 400 on every platform other than Amazon Bedrock, so they replaced it with `computer_toolset_20260801`. The agent also used structured outputs. They added a comment noting that Claude Fable 5.2 does not provide that feature in a CMEK organization, in case the code were ever reused in one.